A clinical study may stop early for reasons of safety, futility, outside evidence, regulation, business or recruitment. Serious adverse events may exceed acceptable risk in rate or severity; an interim analysis may show futility; new external data may render the study obsolete or unethical; FDA or another regulator may request termination; the sponsor may decide for business, financial or strategic reasons; or enough participants cannot be enrolled in a reasonable timeframe. These six circumstances appear in Section 10.2 of the clinical-trial-protocol skill in Anthropic's anthropics/life-sciences repository.